# Small staffs and the "Extend your team" skills

Most nonprofits using Claude are small. On October 26, 2026, Anthropic reported that more than 25,000 nonprofits used Claude in their work and that over 75% of them held fewer than 10 Claude seats. It expected that day's release, the Claude for Nonprofits plugin of skills and connectors, to matter most to these small, local operations.

Price was not their only obstacle. By Anthropic's account, nonprofits pointed to two further barriers: too few people with the skills to put AI to work, and too few tools built specifically for how nonprofits operate. Many also said there were more jobs than people, so everyone covered several roles at once.

The plugin's "Extend your team" skills address that workload in three fields. In marketing, a team can plan a campaign sized to its bandwidth, teach Claude to draft in the organization's voice, and get a second read on content before it goes out. For hiring and people, the skills build a job post with an interview guide and scoring rubric, plan a new hire's first 90 days, and answer staff questions from the organization's own handbook. The board and leadership skills show which skills a board is missing, draft outreach to candidates the organization has in mind, prepare an orientation packet for new members, and plan the deck for the next meeting.